Dana runs revenue operations at a software company and wants Zoom meeting numbers inside the dashboards her team already uses. She asks her developer what the options are. He points to the usage-reporting-analytics use case in the Zoom plugin for Claude, found at `partner-built/zoom-plugin` in the `anthropics/knowledge-work-plugins` repository.

That guide shows three patterns for moving Zoom report data into BI (business intelligence) tools. The first is a CSV export, `exportMeetingsToCSV`, which writes a flat file of meetings. The second is a JSON export to a data warehouse, `exportToDataWarehouse`, which shapes records for BigQuery or Snowflake. The third is a scheduled job built on `node-cron` that runs the warehouse export at 1 AM daily. The guide lists an admin or owner account and the `report:read` scope as prerequisites for Zoom's reporting APIs.